A recruiting app's agent looks up job postings through the company backend. The developer simply forwards the whole database record: dozens of columns, internal row references, and audit fields. The agent needs perhaps three of them.

That lookup is a custom tool in Claude Managed Agents (beta), so the developer's code runs it and decides what goes back to the session. Tool responses should carry only high-signal information. Bloated ones waste context and make it harder for Claude to extract what matters.

Two changes follow. First, identify things with semantic, stable identifiers such as slugs or UUIDs in place of opaque internal references. Second, include only the fields Claude needs to determine its next step. For a posting, the trimmed result might hold the slug `senior-baker-lyon`, the title, and whether the role is still open.